Asked to produce an entire employee handbook in one reply, an onboarding tool crashes with Python's `ValueError`. The developer rereads the prompt and the model name, finds no typo, and notes that the call waits for the whole answer at once.

The error is a safeguard in the Anthropic Python SDK. It is raised when a non-streaming request is expected to need more than approximately 10 minutes. Any of three changes disables it: passing `stream=True`, overriding `timeout` on the client, or overriding `timeout` on the request.

```python
stream = client.messages.create(
    max_tokens=1024,
    messages=[{"role": "user", "content": "Write the handbook."}],
    model="claude-opus-5-6",
    stream=True,
)
```

The timeout routes look like `Anthropic(timeout=...)` and `client.with_options(timeout=...)`. Streaming deserves the first look for a handbook, since a large `max_tokens` without streaming is best avoided: some networks might drop idle connections.